**What does `{"type": "auto"}` do on a custom tool in Managed Agents?**

Used as the tool's `permission_policy`, it has the server check each call to that custom tool. Claude Managed Agents (beta) still doesn't execute the tool, so your application runs the operation, and it should run only the calls that are allowed.

```json
{
  "type": "custom",
  "name": "get_weather",
  "description": "Get current weather for a location",
  "input_schema": {
    "type": "object",
    "properties": {
      "location": {"type": "string", "description": "City name"}
    },
    "required": ["location"]
  },
  "permission_policy": {"type": "auto"}
}
```

Spelling depends on the SDK language. Java and PHP name the field `permissionPolicy`, C# and Go name it `PermissionPolicy`, and the JSON above uses `permission_policy`.